# Annotated request: counting tokens with curl before sending a message

Suppose you have a long prompt and want its size before it goes to Claude. The Token Counting API, part of the Claude API, counts the tokens in a message ahead of sending, which helps you manage costs and rate limits. In this command, `message.json` holds your request body and `$CLAUDE_TOKEN` holds your credential.

```bash
curl -X POST https://api.anthropic.com/v1/messages/count_tokens \
  -H "Authorization: Bearer $CLAUDE_TOKEN" \
  -H "anthropic-version: 2026-10-21" \
  -H "content-type: application/json" \
  -d @message.json
```

**The URL.** `https://api.anthropic.com` is the home of the Claude API, a RESTful API through which your code uses Claude models and Claude Managed Agents. The path selects `POST /v1/messages/count_tokens`.

**The credential.** The bearer value can be an access token or a Developer API key.

**The two fixed requirements.** Direct HTTP requests that call Claude must state the API version in `anthropic-version` (here the example value `2026-10-21`) and must send `content-type: application/json`.

**One conditional addition.** If your credential is a Developer API key scoped to the organization, the request also has to name the workspace that it runs in. Add this line with your own workspace ID:

```bash
  -H "anthropic-workspace-id: wrkspc_01AbCdEfGhJkLmNpQrStUvWx" \
```

An official client SDK would send the authentication, version and content-type headers for you, but the workspace header remains yours to pass with such a key.